**Organization settings > Tunnels** is the claude.ai page where connecting a private Model Context Protocol (MCP) server through a Claude Enterprise MCP tunnel begins. An Owner (Owner or Primary Owner role) creates the tunnel and its tokens there. The infrastructure team takes those tokens and runs the tunnel stack, a few containers from Anthropic's published images, inside the organization's network. To finish, the Owner moves to **Organization settings > Connectors** and adds a connector.